One workspace per dealership is how a car-sales software vendor plans to separate the brochures and price sheets it uploads with Claude's Files API. The team is choosing between AWS and Google Cloud, and the plan behaves differently on each, because the cloud provider's IAM (its access controls) decides who reaches a workspace.

On Claude Platform on AWS, an IAM policy can name a workspace to grant or deny access to it, so access can be set dealership by dealership. On Claude Models on Google Cloud (Anthropic managed), an IAM role applies to every workspace in the Google Cloud project. Workspaces in one project don't limit who can read, use, or manage their resources, so placing all dealerships' workspaces in a single project would not keep them apart. The vendor should settle this before relying on workspaces to separate tenants.